Which parts of a plugin version are encrypted with an organization's own key? For a Claude Enterprise organization that has adopted customer-managed encryption, the answer is the stored files plus `components`, `release_notes`, `manifest_version`, `description`, and `display_name`. Those five fields and the files, as handled by the Plugins API, depend on the organization's customer-managed encryption key.